The Quizlet plugin for Claude, which turns prompts, files and notes into flashcards, comes with two tools. Its Claude marketplace listing gives them under the heading "Tools":

- `generate-flashcards`
- `get-flashcards-generation-status`

The listing shows these two names only, without parameters or individual descriptions, and it names no other tools for the plugin.